**How to plan an animated-explainer builder on Claude Opus 5.6**

Suppose that you want an app in which a physics teacher describes a mechanism, such as a clock escapement, and receives an animation. These steps match the app's needs to what Claude Opus 5.6 offers.

1. **Ask for code as the deliverable.** Claude Opus 5.6 creates animated explainers, simulations, and 3D scenes by writing code. It can also work out how physical parts fit together and operate, which matters for a mechanism.

2. **Count your strict tools.** If the app exposes many operations through strict tool use, a single Claude Opus 5.6 request can carry 256 strict tools. The cap on Claude Opus 5.5 is 20. The larger number is part of the higher schema complexity limits of Claude Opus 5.6. Leave out nonstandard schema keywords such as `nullable`, because with strict tool use Claude Opus 5.6 returns a 400 error for most keywords that aren't part of JSON Schema.

3. **Give the teacher something to watch.** Set `display: "titles"`, and Claude Opus 5.6 can stream thinking titles: short labels that say what it is working on. Titles replace the thinking summary, so the interface shows them in its place. The feature is in beta on Claude 4 and later models.

4. **Decide whose time an estimate describes.** If the teacher asks how long the animation will take, Claude Opus 5.6 usually answers as though it will do the work itself. Its plan might also skip timelines and waiting periods. When the teacher needs a schedule for students or colleagues, have the prompt request a timeline and name the people who will do the work.